# Code review: a plugin deploy job that skips "redundant" requests

The job below, shown as pseudocode, uses the Claude Enterprise Plugins API to keep an organization-owned plugin on an approved version. `served_version_id` identifies the version members receive, and choosing it pins the plugin.

```text
plugin = GET /v1/organizations/plugins/{plugin_id}
if plugin.served_version_pinned and plugin.served_version_id == wanted:
    stop
POST /v1/organizations/plugins/{plugin_id}   (set served_version_id to wanted)
```

**Blocking: remove the early exit.** `served_version_pinned: true` does not say who set the pin last, and no other field does. That origin decides what happens when an administrator saves a version in claude.ai. After an API pin, the saved version is stored until someone chooses it. After a claude.ai pin, it might go live unchosen if the newest version before the save was the served one or a waiting one (stored while its content scan is pending). The flag stays `true` throughout. Only when the previous newest version was something else, such as our unserved upload, does a claude.ai pin hold the save back.

**Older pins need this too.** If this job pinned the plugin before November 8, 2026, treat that pin as though it came from claude.ai. The early exit would prevent the request that replaces it.

Suggested revision:

```text
POST /v1/organizations/plugins/{plugin_id}   (set served_version_id to wanted)
```

Sending it unconditionally is correct even when `wanted` is already served. Each success renews the pin as an API pin and cancels any wait.

**Non-blocking: note the upload side effect.** An API upload that becomes the served version also cancels a wait. The version that had been waiting then reaches members only if someone chooses it, so the job should not expect it to be promoted later without a request.